**`limit` on List Telemetry Destination Workspaces**

`limit` is an optional query parameter of List Telemetry Destination Workspaces, the Claude API endpoint that returns the workspaces on a telemetry destination's list. It sets how many entries each page holds. Values run from 1 to 1,000, and the default is 20. This request asks for 100 entries per page:

```bash
curl "https://api.anthropic.com/v1/organizations/telemetry_destinations/$DESTINATION_ID/workspaces?limit=100" \
    -H 'anthropic-version: 2026-10-21' \
    -H "Authorization: Bearer $ANTHROPIC_API_KEY"
```